A podcast network runs two deployments on the same link between Claude and its episode-archive server, each with its own certificate authority (CA). An engineer replacing one of them wonders whether to tear down the old deployment before building the new one.

When changing the certificate option of an MCP tunnel in Claude Enterprise, the normal order is to set up the second install first. He removes the first install early only if all three of these conditions are true:

1. The second install needs a CA that isn't on the tunnel yet.
2. Another install uses the tunnel's second CA.
3. No other install, except added hosts, shares the first install's CA.

If any condition is false, he skips the early removal. The first install then keeps running until the second install passes the setup page's tool call test.